An IP paralegal has answered the setup questions, shared a spreadsheet of registrations, and now wants to know where everything was saved. The cold-start-interview skill of the ip-legal plugin, in Anthropic's claude-for-legal repository, writes the practice profile (the document describing the user's practice) to this path, creating parent directories as needed:

```
~/.claude/plugins/config/claude-for-legal/ip-legal/CLAUDE.md
```

Its structure follows the template at `${CLAUDE_PLUGIN_ROOT}/CLAUDE.md`. Because the paralegal shared a portfolio export, the skill also seeds a second file with the registrations extracted from it:

```
~/.claude/plugins/config/claude-for-legal/ip-legal/portfolio.yaml
```

Seeding with registrations is conditional on that sharing. Her interview answers are in the first file, and her extracted registrations are in the second.